To get local answers, a parenting app appends "near San Francisco" to every question about weekend activities for toddlers. The developer would like a cleaner way to pass along where each family lives.

Claude's web search tool has a `user_location` parameter that localizes search results to the user's location. It is an object whose `type` must be `approximate`. Beyond that, it needs at least one of `city`, `region` (a region or state), `country` or `timezone`. A family that shared only its state can therefore be localized with `region` alone.

A Messages API tool definition with all four fields looks like this:

```json
{
  "type": "web_search_20250305",
  "name": "web_search",
  "user_location": {
    "type": "approximate",
    "city": "San Francisco",
    "region": "California",
    "country": "US",
    "timezone": "America/Los_Angeles"
  }
}
```

The API returns a 400 error for an unsupported `country` code.